In-house counsel at a bicycle company learns that the infringer he plans to write to operates in a country where the company has never listed any registrations. He wonders which country's law his drafting tool will assume.

The cease-desist skill of the ip-legal plugin, in Anthropic's anthropics/claude-for-legal repository, assumes the jurisdiction declared in the matter or in the `Registered in:` footprint of the practice profile. That profile is the file at `~/.claude/plugins/config/claude-for-legal/ip-legal/CLAUDE.md`.

If the infringing conduct, the counterparty or the forum is somewhere else, the skill tells Claude to flag it before drafting the cease-and-desist letter, because the draft may not apply as written. The skill notes that trademark rights are territorial and that copyright enforcement is jurisdiction-specific. His foreign infringer is therefore a case for that flag.